In six of the eight Anthropic SDK languages, a middleware function hands a request to the next handler by passing nothing except the request. Rust writes `next.run(request)`, Ruby `call_next.call(request)`, PHP `$next($request)`, Go `next(req)`, TypeScript `next(request)`, and Python `call_next(request)`. The two exceptions add a second value. Java includes the request options, and C# includes a cancellation token:

```text
Java: nextClient.execute(request, requestOptions)
C#:   next(request, cancellationToken)
```

Middleware here means the SDK hook that runs code before a request is sent and after the response is received.